An engineering manager has a long style guide and two sample test files that she wants to ship with her team's Claude Code plugin, and she is unsure where such supporting material goes. The `code-quality` sample in the plugin-structure skill (plugin-dev plugin, repository anthropics/claude-plugins-official) shows a place for both. There, every skill gets its own subdirectory under `skills/`, holding a main file named `SKILL.md` and a folder of supporting files. The `code-standards` skill keeps a style guide in `references/`, and the `testing-patterns` skill keeps two JavaScript tests in `examples/`:

```
skills/code-standards/SKILL.md
skills/code-standards/references/style-guide.md
skills/testing-patterns/SKILL.md
skills/testing-patterns/examples/unit-test.js
skills/testing-patterns/examples/integration-test.js
```

Copying this arrangement, she puts her guide in a `references/` folder and her sample tests in an `examples/` folder, each inside the skill it supports.